A policy analyst at a trade association once cited a rule that had been amended months earlier, and he now wants material that is current and can be checked against the original. Lawstronaut, a Claude marketplace plugin that connects Claude to a Model Context Protocol (MCP) server for legal data, makes claims on both points. Its listing says Lawstronaut "delivers continuously updated legal data with comprehensive jurisdictional coverage, so every result is traceable back to its official source." It adds that the data "stays up to date as the law changes." These are three claims by the listing: continuous updates, comprehensive coverage of jurisdictions, and traceability of every result. Among the server's tools are `get_source_url` and `get_document_with_version`.